After a source install of the Claude API's `ant` CLI, check that your `PATH` includes the directory that received the binary, which is `$(go env GOPATH)/bin`. Running `export PATH="$PATH:$(go env GOPATH)/bin"` adds it when it's missing. The source install itself needs at least Go 1.26.11 and consists of a single command, `go install github.com/anthropics/anthropic-cli/v2/cmd/ant@latest`.